Broken links and inconsistencies in a contract are problems that one Claude marketplace plugin says it can help catch. The same plugin is pitched as a way to explain impacts clearly and to base legal reasoning on "contract topology, not just text", that is, on the agreement's structure as well as its words. The plugin making these claims for its MCP server is Definely, listed for legal teams.